The draft announcement "Reduced MCP session initialization overhead", found in the anthropics/claude-ai-mcp GitHub repository and marked as needing comms review, explains a change in how Claude.ai sets up sessions with MCP (Model Context Protocol) servers. According to its details, Claude.ai now performs fewer round-trips during MCP session setup. The draft gives the result as faster connection times for MCP servers.